**How to Build a SumUp Integration with Claude**

The SumUp plugin, found in the Claude plugin marketplace on claude.com, gives Claude skills for SumUp payment integrations across terminal and online checkout flows. A developer uses it to get guided implementation when adding SumUp payment processing to an app.

**1. Ask Claude for the integration.** The plugin is used by asking Claude to help build a SumUp integration. These example prompts show the style of request:

- "Integrate SumUp card payments into my Android POS app"
- "Add SumUp online checkout to my e-commerce site"
- "Set up SumUp Cloud API to control a Solo card reader remotely"
- "Add SumUp payment processing to my Node.js backend"

POS in the first prompt stands for point of sale.

**2. Let the plugin select a path.** According to its marketplace listing, the plugin responds to such a request by identifying the right integration path.

**3. Follow the implementation.** The listing says that the plugin then walks the developer through the implementation end-to-end.

**4. Use the endpoint specifications.** The plugin also provides endpoint specifications, which the listing describes as coming with retry and error handling.

**5. Review the failure handling and the test plan.** The listing states that every implementation includes failure handling strategies and validation test plans, so both should be present in the result whichever kind of integration was requested.